Developing base editors or creating whole-genome CRISPR libraries produces new tools for manipulating biology, whereas using CRISPR for deep mutational scanning is a novel way of manipulating a biological system. The scientific-problem-selection skill in Anthropic's Bio-Research plugin separates these two kinds of advance in its Intuition Pumps reference. Tool-building falls under the Technology dimension of the Perturbation pillar, and the novel way of manipulating falls under that pillar's Logic dimension.